A backend developer types his work address at the Claude login and gets "Check which account you're signed in to." Later, in his terminal, the Claude Code CLI stops during authentication with an email mismatch error. He assumes that he mistyped something.

Both are listed symptoms of a Microsoft Entra ID SSO/SCIM email mismatch, which affects Claude Enterprise plans and Console organizations that use SCIM provisioning, but not Team plans. The first message appears when the single sign-on (SSO) callback shows a different email than the one entered at login. The second appears in the Claude Code authentication flow.

Claude matches logins to provisioned seats by exact email string, and Entra can feed SCIM provisioning and SSO from different user attributes. The developer should report both symptoms to his Entra administrator, who can compare the SCIM email mapping with the SSO email claim.